Billing thresholds, approval chains and sign-off from above are topics for midsize and large firms, while in-house counsel get questions on their escalation matrix, the identity of the GC/CLO and the point at which a matter goes to the business. Government, legal aid and clinic users instead cover how they are supervised and what restrictions apply to their practice. This split by practice setting is laid out in `/cold-start-interview`, the skill that configures Anthropic's corporate-legal plugin in the anthropics/claude-for-legal repository.